The international-expansion skill is part of the employment-legal plugin in Anthropic's claude-for-legal GitHub repository. Its description calls it a reference: an implementation-planning framework for international hiring. Users do not invoke it directly. Two other commands, `/expansion-kickoff` and `/expansion-update`, load it, and its frontmatter marks it accordingly:

```yaml
name: international-expansion
user-invocable: false
```

The framework covers framing the choice between an employer of record (EOR) and a local entity, cross-functional triggers for tax, finance and HR, structured briefing requests for outside counsel, and a persistent gap tracker.